`next(...)` over `response.content` extracts the final answer once a Claude Fable 5.1 tool loop in the Anthropic Python SDK has ended. Here `response` is the last result that the API returned. The generator yields `block.text` for blocks whose `type` is `"text"`, and `next` takes the first of them. The second argument, `""`, is the fallback returned when the response contains no text block.

```python
print(next((block.text for block in response.content if block.type == "text"), ""))
```